**Response shape of List External Keys**

List External Keys, the Claude API's beta endpoint at `GET /v1/organizations/external_keys`, returns an object with two fields. `data` is an array of `BetaExternalKey` objects, which are the external key configs on the current page. `next_page` is either a string or null. As a string, it is an opaque cursor for the following page. As null, it means that no more results remain.